A spreadsheet goes into a Claude Managed Agents session and a finished report comes out. Both transfers go through one interface. The spreadsheet is uploaded first with `POST /v1/files`, which makes it available for use as a session resource. The agent then writes its report to the directory `/mnt/session/outputs/`, and the developer retrieves it with `GET /v1/files/{id}/content`. The interface that covers the upload of inputs and the download of agent outputs is the Claude Platform Files API, exposed in the TypeScript SDK under `client.beta.files`.